Suppose an organization owner in Claude for Government types a question in the admin portal about the seats of an organization run by someone else. The question can't direct Claude to that organization. A different tenant is equally out of reach. Both restrictions belong to Ask Claude, the portal's question panel for administrators, and they hold no matter which question is asked.